**Q: How was Claude Fable 5.1 judged on finding the cause of production incidents, and how did it do?**

The customer behind the Bits Investigation agent described its method in a testimonial on Anthropic's Claude Platform page. Its incident investigation evals use real production incidents to assess how effectively Bits Investigation produces root cause analyses, which are explanations of what caused an incident. The agent's output is evaluated against root causes identified by the company's engineers. On those evals, the customer called Claude Fable 5.1 "a leading model." It said Fable 5.1 demonstrated stronger reasoning than Opus 5 and successfully diagnosed the most complex production incidents the customer had tested.